Months ago, a brewery's developer added a small metrics container and a `ports` entry to the Compose file that links Claude to the keg inventory. Now she wants to push an edit while the taproom managers keep asking questions.

For an MCP tunnel in Claude Enterprise, the no-gap Docker Compose change runs a second Compose project beside the first. It is available only when all four of these are true:

* The tunnel is under its tunnel client limit.
* `docker-compose.yaml` contains no service other than `setup`, `mcp-proxy` and `tunnel-client`.
* The file sets no `name`, `networks`, `ports`, `container_name` or named volume.
* The MCP servers don't use the first project's Docker network.

Her file breaks the second and third conditions. A single failed condition is enough to rule the method out, so with this file she deploys the standard way and accepts a gap.